Mechanics ask a classic car parts finder things like which carburetor fits a particular engine. Search results come back full of listings for unrelated models, so the developer is sketching an extra step that would weed them out before Claude answers.

Dynamic filtering in the Claude API's web search and web fetch tools already performs that step. Claude writes and executes code that filters search results before they reach the context window, so the unfiltered material stays out of it. This improves accuracy and token efficiency. The feature is for Claude 4.6 and later models, Fable and Mythos included, and it is supported by `web_search_20260209`, `web_fetch_20260209` and later versions.

To use it, the parts finder picks one of those models and declares `{ "type": "web_search_20260318", "name": "web_search" }` in `tools`. Filtering then activates automatically, with no beta header.